`JsonField<T>` wraps field values throughout the Anthropic Java SDK, where a developer might expect a bare `T`. Three capabilities follow from the wrapper. The SDK can represent an absent value separately from one that is explicitly null. It can check a Claude API response against the expected shape lazily. It can also allow use of API functionality that is undocumented.